# How to list your organization's Claude Tag Slack workspaces with curl

The beta Claude Tag API, part of the Claude API, has a List Slack Workspaces method that returns the set-up Slack workspaces an organization owns, newest first by `created_at`. These steps call it from a shell.

**1. Put the API key in the environment.** The request below reads it from `ANTHROPIC_API_KEY`.

**2. Send a GET request to `/v1/organizations/claude_tag/slack_workspaces`.**

```bash
curl https://api.anthropic.com/v1/organizations/claude_tag/slack_workspaces \
    -H 'anthropic-version: 2026-10-21' \
    -H 'anthropic-beta: experimental-claude-tag-2026-10-21' \
    -H "Authorization: Bearer $ANTHROPIC_API_KEY"
```

Three headers go with the call. The version header is `anthropic-version: 2026-10-21`, and the beta header sent alongside it is `anthropic-beta: experimental-claude-tag-2026-10-21`. The third carries the credential: the key travels as a bearer token in `Authorization`. That header is wrapped in double quotes so that the shell substitutes the variable.

**3. Read the result.** A 200 response is a JSON object with two members, `data` and `next_page`. The `data` array holds one object per workspace, and every such object has seven fields:

- `id`, the workspace's identifier, which starts with `slws_`
- `type`, always `"slack_workspace"`
- `created_at` and `updated_at`, both date-times
- `slack`, an object whose `workspace_id` is Slack's own identifier, starting with `T`
- `settings`, the workspace's Claude Tag settings
- `sources`, the settings level behind each value

**4. Fetch further pages.** When `next_page` is a string, pass it back in the `page` query parameter. It is null on the last page. A page holds 20 workspaces unless `limit` sets another number between 1 and 100, and a cursor resumes only a request with the same `include_inherited` value.